Notion's Claude-powered AI assistant proved especially valuable for onboarding new employees, according to Simon Last, the Notion co-founder who leads its AI efforts. "When someone new joins the company, they use it 10-20 times daily," Last said. He added that Notion gets consistent feedback calling the assistant "amazingly useful for the first few weeks." Notion is a collaborative AI workspace, and Claude powers AI features across it, including Enterprise Search, which answers questions from a workspace's entire knowledge base and connected apps.